Ingrid, a mobile developer, works in the Code tab of the Claude desktop app, signed in with her Claude account. She wants Claude Code to load all tools from her MCP (Model Context Protocol) servers upfront. A colleague who uses the terminal told her that setting `CLAUDE_CODE_DISABLE_EXPERIMENTAL_BETAS` does this, so she set it herself, but her tools still appear to load on demand.

The desktop app's Code tab is an exception. Elsewhere, that variable keeps MCP tool search off; tool search is the feature that defers tool definitions until Claude needs them. In the Code tab, when you set the variable yourself and sign in to the app with a Claude account, tool search can stay on. To turn it off there, Ingrid also sets `ENABLE_TOOL_SEARCH` to `false`, the value that loads all MCP tools upfront with no deferral.